**Message threads ride on the Messages API**

Message threads, a beta Claude Platform feature that stores a conversation briefly on the server, are used through the Messages API. The applicable endpoint is `/v1/messages`, with a `thread` parameter added to the request along with the `message-threads-2026-08-12` beta header:

```json
"thread": {"type": "create"}
```

Other request types do not accept the parameter. A token counting request that includes `thread` returns a 400 error, and a Message Batches item that includes it ends with an `invalid_request_error` in the batch results.